The Tahoe Lead Removal Project gathered 832 petition signatures in support of removing the decommissioned lead cables from Lake Tahoe, which Anthropic's case study presents as evidence of broad community support. Claude contributed to the community education side of the campaign by helping translate complex technical information into accessible materials for public engagement and petition drives.